# Workers on a self-hosted Claude Managed Agents server

Workers are part of what you operate when you run Claude Managed Agents on your own server, alongside the server's own database. A worker polls an environment for work and handles the calls in a session that need one.

The dependence on workers begins with environments. Cloud environments exist only on the hosted service, and a request to create one on a self-hosted server fails with a `400` error. The supported path is a `self_hosted` environment with workers deployed for it. Teams that already run self-hosted sandboxes with the hosted service can keep their workers: the same ones can be pointed at the new server, though they must be reconfigured first.

Polling is the mechanism by which work arrives. A self-hosted server sends no webhook notifications, so workers poll for work, and applications that want to track a session read its event stream.

The server does not require a worker to be present when a session begins. The session starts anyway, reaches the first call that needs a worker, and stalls there without reporting an error. For that reason, every environment should have a worker polling it. MCP tools and web tools are the exception, since they run without a worker.

How a worker is launched also affects files. The Files API is off after installation, and no uploads are possible until it is set up. Once it is on, three limits still apply:

- Workers that you start yourself do not receive files.
- On Kubernetes, sandboxes receive files only after you also turn on copying.
- Clients cannot download uploads.

An agent that works from uploaded files therefore needs both the Files API setting and a deployment through which files can reach it.